**Combining a resent summary with prompt caching**

Every request that follows a summary opens its `messages` with the same summary block, so an application that uses prompt caching may want a cache breakpoint directly after it. With Claude's on-demand compaction, a beta feature in which the application asks for the summary, the breakpoint is set on the summary block itself. Marking the `compaction` block with `cache_control` produces a breakpoint positioned after the summary.